Rows in a craft brewery supplier's change-request queue each edit something Claude works with, and the developer wants one lookup table that routes refused rows to the right person. The queue calls the Claude Tag API, a beta for Claude Enterprise organizations only. Its edits target Bundles: their instructions, repositories, plugins, credentials, or domain entries. Such a change can be refused with one of four Bundle error codes, found in `error.details.error_code`. All four have status `400`, so the table has to key on the code:

```python
NEXT_STEP = {
    "bundle_on_call": "Change the Bundle in claude.ai",
    "bundle_attachment_not_supported": "Use claude.ai; credential deletes still work by API",
    "cmek_operation_unsupported": "Ask the Anthropic account team",
    "cmek_not_ruled_out": "Ask the Anthropic account team",
}
```

CMEK stands for customer-managed encryption keys. A code missing from the table is handled by its HTTP status.